An architect wants one model served only from a particular AWS account, even when that account's upstream fails. His Claude apps gateway reaches the account through `bedrock-isolated`, an Amazon Bedrock upstream with `assume_role` (Claude Code v2.1.281 or later), and lists other upstreams too.

A custom id in the `models` block of `gateway.yaml` pins the model. Its `upstream_model` map contains only that upstream's name:

```yaml
models:
  - id: restricted-claude-opus-4-8
    upstream_model:
      bedrock-isolated: us.anthropic.claude-opus-4-8
```

The id must be custom, not a built-in model name. For `restricted-claude-opus-4-8` the gateway skips every other upstream, so neither the request nor the token count for an aborted request can fail over to another account.